Workshop attendees learning to build a trivia-night question writer need a first request that is short enough to type from a slide. The instructor has had everyone run `ant auth login` with `ant`, the Claude Platform command-line tool, and now has to decide what goes in the request body.

Anthropic's `curl` example for `ant` credentials has three fields in it. The JSON is passed with `-d` to the Messages API at `https://api.anthropic.com/v1/messages`:

```bash
curl https://api.anthropic.com/v1/messages \
  -H "Authorization: Bearer $(ant auth print-credentials --access-token)" \
  -H "anthropic-version: 2026-10-21" \
  -H "content-type: application/json" \
  -d '{
    "model": "claude-opus-5-6",
    "max_tokens": 256,
    "messages": [{"role": "user", "content": "hi"}]
  }'
```

`model` is `claude-opus-5-6`, `max_tokens` is 256, and `messages` is an array with a single `user` message whose content is `"hi"`. The access token rides in `Authorization` as a bearer token, and CI jobs use Workload Identity Federation instead.